**Skipping authorization for a user who already has valid tokens**

A user with unexpired tokens goes straight to the app in the Zoom plugin's In-Client OAuth example, which belongs to the `zoom-apps-sdk` skill in Anthropic's `knowledge-work-plugins` repository. Two conditions must both hold on the backend: the session contains tokens, and their `expires_at` timestamp is greater than `Date.now()`. The frontend learns the result by fetching the `/api/auth/status` endpoint before it attempts any new authorization.

```javascript
const response = await fetch('/api/auth/status');
const { authorized } = await response.json();
if (authorized) {
  showApp();
  return;
}
```